**Why an accepted MCP proposal can stay short of `Final`**

A Model Context Protocol (MCP) Standards Track proposal that alters observable protocol behavior remains at `Accepted` while the conformance repository lacks a merged scenario testing its normative requirements. The scenario must also come with a traceability file, a structured mapping of each requirement to a check or a documented exclusion. This gate on the `Accepted → Final` step was introduced by SEP-2484, which was created on 2026-03-27 and holds Final status itself.